**Worked example: three requests to Claude with the Harvest plugin**

The marketplace listing for the Harvest plugin for Claude offers three example requests. The project names in them are samples.

The first is a question about past work: "what did I work on this week". The second begins tracking new work: "start a timer for the Acme redesign". Both concern time, and the plugin lists four time-tracking tools:

```
get_running_timer
get_time_report
list_time_entries
delete_time_entry
```

The third example moves from time to billing: "invoice the tracked time on the rebrand project". For invoices, the plugin lists four tools, one of which names tracked time directly:

```
create_invoice
create_invoice_from_tracked_time
get_invoice
list_invoices
```

Four further tools in the list deal with expenses:

```
create_expense
get_expense
list_expenses
list_expense_categories
```

Suppose that, after invoicing the rebrand work, the user asks Claude for a financial summary of the project. A caution from the listing applies at this point. Financial summaries from the Harvest plugin are based on the invoice line items, meaning the individual entries on invoices, that Harvest returns. According to the listing, such summaries are not an authoritative statement of project profitability. The user in this example should read the summary as a view built from those line items and should not take it as the definitive answer on whether the rebrand project was profitable.